**I write Rust and Java. How do I opt in to a Files feature that hasn't left beta?**

*Specifically, I want a file list narrowed to one Claude Managed Agents session.*

Use the SDK's beta Files namespace, which is `client.beta().files()` in both languages, and supply the feature's beta name. Java takes it through `.addBeta()`, and Rust takes it through `.add_beta()`. The other Anthropic SDKs differ: Python, TypeScript, PHP and Ruby accept `betas`, while C# and Go accept `Betas`.

Your case is one such feature. Under a Managed Agents beta header, the `scope_id` parameter restricts a file list to the files of a single session. Ordinary Files API calls need no beta header and belong in the stable namespace, `client.files()`.